**Telling whether a Claude model can still be called or adopted**

An organization with existing access can keep calling a model that is on its way to retirement, while new adopters are shut out; the Claude Models API labels that stage `deprecated`. Once inference requests that name the model fail, the label is `retired`, and the entry survives in the catalogue only as a historical record of the retirement. A model that is usable, accepts new adopters and has no retirement scheduled is `active`, the default value. `GET /v1/models` reports this stage for each model in the `lifecycle` field.